**Making permissions follow group membership in Claude Enterprise**

An admin who wants a member's permissions to depend on their groups, and on the custom roles those groups carry, should work from roles outward. Custom roles are built first under Organization settings > Roles. Groups come next, made under Organization settings > Groups or synced from the identity provider. The roles are attached to the groups, members are placed in them, and every member's organization role is switched to Custom. Turning on the per-group features for the organization comes last, never earlier. This sequence is the recommended setup for group-based access on Claude Enterprise plans.